One team wants a process that stays up and serves the queue, another wants workers started by an incoming webhook, and a third wants every session in a sandbox of its own. Claude Managed Agents accommodates all three when tool execution happens in self-hosted sandboxes, a beta feature that keeps it on infrastructure you control. The corresponding patterns are called the always-on worker, webhook-triggered workers, and one sandbox per session.